**Q: I thought `otlpProtocol` applied to everything Claude Desktop on third-party (3P) exports. We set it to `grpc`, yet some records are still sent as JSON over HTTP. Bug?**

That's expected, because the protocol applies per session type. Code sessions export over the protocol you configured, including `grpc`. The desktop application's own event stream, which has the `service.name` value `claude-desktop`, always exports over `http/json`, whatever `otlpProtocol` is set to.

The stream's endpoint stays the same, so if `otlpEndpoint` points at an OTLP/gRPC receiver, those app events never reach your OpenTelemetry collector. Setting `http/protobuf` with the OTLP/HTTP receiver's address lets one collector receive the Claude tab, Code session, and app streams.